**Giving a Managed Agents session a goal, a rubric and an iteration limit**

Suppose an agent should build a DCF model for Costco as an .xlsx file, with a rubric kept in a file and no more than five iterations. In the Claude Managed Agents beta, one event expresses all three things. The goal goes in `description`, the file reference goes in `rubric`, and the number goes in `max_iterations`. The event's type is `user.define_outcome`.

```json
{"type": "user.define_outcome", "description": "Build a DCF model for Costco in .xlsx", "rubric": {"type": "file", "file_id": "file_01..."}, "max_iterations": 5}
```